Keeping a chart accurate involves both its axes and its numbers. Panels meant for comparison need consistent scales, a bar chart needs a y-axis that begins at zero, and an axis break must not mislead by going without clear notation. Values should carry suitable precision instead of running to 10 decimal places. Anthropic lists these points under "Accuracy" in create-viz, a skill within the Data Analyst plugin of the knowledge-work-plugins GitHub repository.